Quality that degraded as context piled up was the hardest engineering problem for one Claude Code team in the period before the 1M-token context window and memory features. Its answer was to keep persistent memory in files and to coordinate multiple agents through file handoffs, patterns that came ahead of capabilities Anthropic later released natively. Task decomposition and context chaining remain core strategy there, on the reasoning that context taxonomy and consistent output count for more than raw context length at enterprise scale. The team belongs to LG CNS, whose file-mediated approach started as that workaround.